After a high monthly bill, a startup founder assumes the only fix is to move from a larger Claude model to a smaller one. Anthropic describes a second control, effort level, which also affects the balance of quality, speed and cost. Its model selection article of July 24, 2026 made two claims about it. Higher-class models at higher effort offer the best possible performance. Higher-class models at lower effort can sometimes be more efficient than smaller models. The word "sometimes" matters, since the result isn't guaranteed for every workload. The founder can compare the current model at a lower effort level against a smaller model on the same tasks. Anthropic pointed readers to "Choosing a Claude model and effort level in Claude Code" for more detail.